The **Claude Code** role and the **Developer** role are the two roles an admin chooses between when inviting Claude Code users to a Claude Console organization. They differ in which API keys a user may create. Someone with the **Claude Code** role can only create Claude Code API keys. Someone with the **Developer** role can create any kind of API key.